**Briefing: Anthropic's guide "Claude for the legal industry"**

*What it is.* "Claude for the legal industry" is a guide that Anthropic publishes on claude.com about using Claude, its AI, in legal work. The page lists it as a 32-minute read.

*What it contains.* The guide has three kinds of material. It goes through each product in turn, it presents examples from customers across the legal industry, and it gives tips on rolling Claude out inside an organization.

*How it describes the profession.* The guide opens with the statement that "The legal profession is at an inflection point," meaning a turning point. Anthropic's reason is that legal work is becoming more demanding, and it names three pressures:

1. Matters are more complex.
2. Clients expect faster turnaround.
3. Hiring is harder than it used to be.

*What it claims about AI.* According to Anthropic, AI has matured over the same period. Once a curiosity, it is now a practical tool, and the guide says that it can help with all three of the pressures above.

*What it predicts.* The guide makes a forecast about two kinds of organization, firms and legal departments. Those that adopt AI thoughtfully now, it argues, will be better positioned for what comes next. The prediction carries two conditions: the adoption is thoughtful, and it happens now.